The `tools` array and the content of your reply both matter when a Claude API response mixes a client `tool_use` block with a `server_tool_use` block that has no result yet. Keep `tools` the same, and send a user message holding nothing except the client tools' `tool_result` blocks:

```json
{
  "role": "user",
  "content": [
    {
      "type": "tool_result",
      "tool_use_id": "toolu_01A09q90qw90lq917835lq9",
      "content": "15 degrees"
    }
  ]
}
```

For a server tool that Claude called directly, the API runs it on this request, and its result block opens the next response.